Your Anthropic account team is the source of the certificate authority (CA) fingerprint when a Claude Enterprise MCP tunnel runs a release earlier than 3.0.0. Ask them for it, and leave every certificate in place until you have their answer. The caution has a concrete reason: once a CA is revoked, any install that still uses it fails requests immediately, until an Owner adds it again or you replace it.